**The `while response.stop_reason == "tool_use"` loop (Claude API, Python SDK)**

`while response.stop_reason == "tool_use":` drives the tool-use loop in the Claude Cookbook notebook "Extended thinking with tool use", which runs on Claude Sonnet 5.5 (`claude-sonnet-5-5`). The history list, `full_conversation`, begins with only the user's message. On each pass the code stores Claude's turn, executes the requested tools, adds their results and sends a follow-up request. It exits once Claude stops asking for tools and gives its final answer.

```python
full_conversation = [user_message]
while response.stop_reason == "tool_use":
    full_conversation.append({"role": "assistant", "content": response.content})
    # execute the tools and build tool_results here
    full_conversation.append({"role": "user", "content": tool_results})
    response = client.messages.create(
        model="claude-sonnet-5-5",
        max_tokens=16000,
        thinking={"type": "adaptive", "display": "summarized"},
        output_config={"effort": "xhigh"},
        tools=tools,
        messages=full_conversation,
    )
```